**Finding tools by keyword, name shape or word order**

Three search needs come up often when Claude looks through a tool catalog in the Claude API. To find tools whose name or description contains one keyword, a bare word works: `"weather"`. To catch a family of similarly named tools like `get_weather_data` and `get_user_data`, a wildcard fills the middle: `"get_.*_data"`. To find two words whichever comes first, an alternation covers both orders: `"database.*query|query.*database"`. All three are Python `re.search()` patterns of the kind Claude 4.5 and later models write with `tool_search_tool_regex_20251119`, the regex variant of the tool search tool.